# Four mistaken beliefs about Managed Agents cloud environments

Claude Managed Agents (beta) runs an agent inside a sandbox, and an environment is the stored configuration for that sandbox. The beliefs below sound reasonable for `type: cloud` environments, and each one is wrong.

**"Sessions on the same environment work in the same container."** What the sessions share is configuration. You create the environment one time and pass its ID as a string in `environment_id` whenever a session starts, and every session receives its own isolated sandbox, a fresh Linux container.

**"If I say nothing about networking, the sandbox is locked down."** That depends on where you create the environment. The Claude Console form opens with **Limited** selected and nothing else allowed. An API create request that leaves out `networking` gets `unrestricted` outbound access, so API requests should state the field explicitly.

**"A bare `limited` setting cuts the agent off from everything, including my repository."** With `"networking": {"type": "limited"}` and no other fields, no hosts are allowed. Files, memory stores and GitHub repositories that you attach to the session stay available anyway. Network access grows when you list hosts in `allowed_hosts` or set `allow_package_managers` or `allow_mcp_servers` to `true`.

**"Turning on both allow flags gives the web tools something to reach."** The two flags widen access for the sandbox, but they add no hosts for `web_search` or `web_fetch`. Under `limited` networking, while `allowed_hosts` lists no hosts, no call to either tool returns a page or a search result, whatever `allow_package_managers` and `allow_mcp_servers` are set to.